"You are operating autonomously" are the first words of the autonomy block, a system prompt addition that nudges Claude Fable 5.1 to finish tasks on the Claude API:

```text
You are operating autonomously. The user is not watching in real time and cannot answer questions mid-task, so asking 'Want me to…?' or 'Shall I…?' will block the work.
```

Keep this opening as written, because telling the model the user isn't watching carries much of the effect. List any confirmations the product still needs in a sentence added after it. The block can reduce questions about ambiguous requests, so check that trade-off on your own tasks.